**Do I relearn method names for beta batches?**

*Our team wrapped `$client->messages->batches` from the Claude PHP SDK in a small service class. One job now needs a beta feature, and I assumed the beta side has its own method names. True?*

The names stay the same. Beta Message Batches live under `$client->beta->messages->batches`, which mirrors `$client->messages->batches`, so your wrapper keeps calling `create()`, `retrieve()` and `resultsStream()`. What's new is the `betas:` argument, which both `create()` and `resultsStream()` take:

```php
$batches = $client->beta->messages->batches;

$batch = $batches->create(requests: $requests, betas: $betas);
// poll retrieve($batch->id) until processingStatus === 'ended'
foreach ($batches->resultsStream($batch->id, betas: $betas) as $entry) {
    echo $entry->customID, "\n";
}
```

Here `$requests` is your list of batch requests and `$betas` holds the betas you're opting into.